# Singleton, Delegate, Subscribe: The Architecture Pattern in Zoom's Windows Video SDK Skill

The `video-sdk/windows` skill, part of the partner-built Zoom plugin in Anthropic's anthropics/knowledge-work-plugins repository, presents one idea about the Zoom Video SDK for Windows as its key insight: "Once you learn the 3-step pattern, you can implement ANY feature". It calls the pattern a universal formula and abbreviates it as Singleton → Delegate → Subscribe.

First, the developer gets the singleton, a single shared SDK object. Second, the developer implements the delegate, the class whose callback methods receive the SDK's events. Third, the application subscribes and uses the feature.

The skill's documentation sits in four folders, and they support these steps. The `concepts/` folder explains the pattern itself, maps the 5-level singleton hierarchy, and compares Canvas with raw data rendering. The `references/` folder holds the API hierarchy with its error codes, a guide to the official samples, and the Delegate Methods reference for all 80+ callback methods. That reference matters at the second step, because the skill says abstract class errors come from virtual methods that were left unimplemented, and it sends readers there to fix them.

Working code lives in `examples/`. It covers session join, video rendering, screen share subscription, YUV420 video capture, PCM audio capture, a virtual camera and virtual mic, cloud recording, the command channel and transcription. The same folder shows Win32, WinForms and WPF integration along with C++/CLI wrapper patterns for .NET. Finally, `troubleshooting/` contains guides to the Windows message loop, build errors and common issues.